**The OpenShell Policy Advisor skill: what it is and where it comes from**

The anthropics/claude-quickstarts repository includes a short skill file, `SKILL.md`, titled "OpenShell Policy Advisor". It gives an agent instructions for working inside an NVIDIA OpenShell sandbox when the sandbox's policy blocks a request. The file sits in a `policy-advisor` folder under `managed-agents/self-hosted-sandboxes/openshell-policy/sandbox/openshell-skills/`.

The text is NVIDIA's. It is one of two files that make up NVIDIA OpenShell's policy advisor guide, and the quickstart carries them unmodified from OpenShell v0.1.2 under the Apache License 2.0. The copyright line reads "Copyright (c) 2025-2026 NVIDIA CORPORATION & AFFILIATES".

A front matter block at the top of the file names the skill and says when it applies:

```
---
name: openshell-policy-advisor
description: Use when an OpenShell sandbox returns policy_denied, mentions policy.local, or needs a narrow network policy proposal.
---
```

Three situations therefore call for the skill. The sandbox may return `policy_denied`, the failure an agent sees when policy refuses a request. It may mention `policy.local`, the host where the skill sends the agent to view the current policy and submit proposals. Or it may need a narrow network policy proposal.

The body of the skill opens with its central instruction, which carries a condition: "When a request fails with `policy_denied`, do not treat the denial as final if the user task still needs the request." The advice to keep going applies only while the user's task depends on the blocked request. In that case the skill directs the agent to propose a policy change and wait for approval before trying again.